Slow storage can break a file download from a Claude connector in several ways. It may wait longer than 30 seconds before it begins answering a `GET`. It may deliver less than 1.875 MiB during some 30-second stretch, or use more than 30 seconds plus 1 second per 256 KiB for the body. Or a single `GET` may run beyond 290 seconds from start to finish. Each case fails the download, under the time limits that Claude sets for transfers through `io.modelcontextprotocol/files`, an experimental MCP extension.